**Namespaces for self-hosted Claude Managed Agents on Kubernetes: which ones, and any labels?**

Create two yourself before installing the Helm charts: `cma-server` for the servers, and `cma` for the sandbox pods and the dispatcher that assigns them to sessions. Each one gets the same pair of pod security labels, which set enforcement to `restricted` and the enforcement version to `latest`:

```bash
kubectl create namespace cma-server
kubectl label namespace cma-server pod-security.kubernetes.io/enforce=restricted pod-security.kubernetes.io/enforce-version=latest

kubectl create namespace cma
kubectl label namespace cma pod-security.kubernetes.io/enforce=restricted pod-security.kubernetes.io/enforce-version=latest
```

The install as a whole needs cluster-admin rights or the equivalent. The charts come in the release archive, which you request through your Anthropic account team.